# Local and remote sessions compared: not-found behavior in the Claude Compliance API

The Compliance API exposes two kinds of sessions. Local sessions run on users' machines, and remote sessions run in the cloud. Both report an unreadable session as a 404 with type `not_found_error`, but the causes differ.

| | Local | Remote |
| --- | --- | --- |
| ID form | `clls_` identifier | `cse_` identifier |
| 404 message | `Local session not found.` | `Remote session not found.` |
| Has a `pending` state | No | Yes |
| Malformed ID | 400 Bad Request | 400 Bad Request |

**Local causes.** `GET /v1/compliance/apps/sessions/local/{session_id}` and `GET /v1/compliance/apps/sessions/local/{session_id}/messages` share one message and do not reveal which of four cases applies:

- The ID is not a session in an organization the key can read, which includes IDs under another parent organization.
- The session never existed.
- Zero data retention is in effect for the session.
- All of its activity is older than the retention period of the organization that ran it.

**Remote causes.** `GET /v1/compliance/apps/sessions/remote/{session_id}/messages` returns its 404 in three cases:

- The session does not exist or has been deleted.
- It belongs to an organization the key cannot read.
- Its `status` is still `pending`, so no transcript exists yet.

The last remote case ends when the session starts. Local sessions are not provisioned through a `pending` state, so `Local session not found.` has no transient counterpart.

Badly formed IDs never reach these 404s. A value that is not a well-formed `clls_` identifier on a local endpoint, or not a well-formed `cse_` identifier on the remote messages endpoint, is rejected with 400 Bad Request.